**Saving progress when litigation setup is interrupted**

A user who has to leave setup midway does not lose earlier answers. Saying "stop", "pause" or "let me come back to this" prompts Claude, under its instructions, to save a partial configuration. Fields not yet answered are marked `[PENDING]`, a separate marker from `[PLACEHOLDER]`, and the file begins with a comment recording the stopping point:

```
<!-- SETUP PAUSED AT: [section name] — run /litigation-legal:cold-start-interview to resume -->
```

This pause mechanism is specified in the cold-start-interview skill of the litigation-legal plugin in the anthropics/claude-for-legal repository.